An audit trail that a regulatory inspection can follow is one aim of the accountability text in a drafted trial protocol. Supporting it are four data points for dispensed product (date dispensed, quantity, lot number, expiration date), drug accountability logs with subject ID assignment, and pharmacy verification with double-checks. Unused product has return and reconciliation procedures, and expired or unused stock has destruction procedures. Anthropic's clinical-trial-protocol skill, in the anthropics/healthcare repository, places all of this in Section 6.3.